**Artifacts in Claude Enterprise and BAA coverage**

Artifacts in Claude Enterprise are eligible under Anthropic's Business Associate Agreement (BAA) only when they are artifacts in chat. Three kinds are left out: published artifact pages, artifacts in Cowork (local mode) and artifacts in Claude Code (local mode). None of these three is covered, even if it is accessible in the organization. Coverage for artifacts in chat requires the Primary Owner to activate HIPAA compliance in organization settings and accept the BAA.